Before a staff member puts case notes, assessments, service history, client names or anything about minors into Claude, the example nonprofit AI use policy from Claude Academy requires a conversation with the policy owner. Names get one extra ruling: since simply being known as a client can be sensitive in certain programs, the policy owner makes a single decision on whether names are ask-first or off-limits. Health details, disability details and immigration status are excluded unless the organization has the HIPAA-ready version of Claude (Enterprise plans only, not Team). The policy groups this material as client-identifying information on its ask-first list.